**One response, several messages in the Agent SDK stream**

A single response from Claude in the Claude Agent SDK loop can hold text, one or more tool call requests, or a mix of the two. The SDK does not deliver such a response as one object. Each content block, such as a text block or a tool call request, arrives separately, so a response with a text block and a tool call produces two messages that share a message ID. Each of those messages is an `AssistantMessage`, in Python and TypeScript alike.